**I archived a tunnel last week and now it doesn't show up when I call `GET /v1/tunnels` on the Claude API. How do I get it to appear in the list?**

That is the default behavior: the List Tunnels endpoint excludes archived tunnels. Whether they appear is controlled by `include_archived`, an optional boolean query parameter that defaults to false. Set it to true and archived tunnels are included in the results:

```bash
curl "https://api.anthropic.com/v1/tunnels?include_archived=true" \
    -H 'anthropic-version: 2026-10-21' \
    -H 'anthropic-beta: mcp-tunnels-2026-06-22' \
    -H "Authorization: Bearer $ANTHROPIC_API_KEY"
```

The `anthropic-beta` header shown here is required because the Tunnels API is in research preview, and the API may change without a deprecation period.